Planning savings for a backfill, an evaluation run, or a scheduled agent job on Claude Platform starts with prompt caching, and the next-largest free lever for such unattended work is the Batch API. Before moving a job over, check whether it uses fast mode, message threads, or Claude Managed Agents sessions, because batching does not combine with any of them. It does combine with most of the other cost levers.